A controller holds ETH in one wallet on both Ethereum and Arbitrum. She expected one total in her balance check and got two lines instead.

That is deliberate. The tres-asset-balance-validation skill in the TRES Finance plugin for Claude Code matches native tokens such as ETH and BNB per chain first, mapping DeBank's `chain` field to TRES platforms. A wallet with 0.00956 ETH on Ethereum and 0.001168 ETH on Arbitrum produces one row matched to `chain: "eth"` and another matched to `chain: "arb"`.

Multi-chain balances are aggregated only as a fallback, when DeBank returns fewer entries than TRES for the same symbol, and the row then gets a note like `"Aggregated: ETH (eth) + ETH (arb)"`. The skill's reasoning is that adding everything up first can hide a perfect match on one chain behind a gap on another.